**What `input_tokens` counts under prompt caching**

`input_tokens`, a field in the Claude API's `usage` data, does not represent everything you sent when prompt caching is in use. It counts only the tokens after the last cache breakpoint, the point where the cached prefix ends. Those tokens were neither read from the cache nor used to create a cache entry. When caching is effective, this number is typically much smaller than the total input, a gap that matters for understanding both costs and rate limits.